**Mac with two profiles shows no organization sign-in in Claude Desktop**

On a Mac that should connect to Claude for Government, Claude Desktop may open to the claude.ai sign-in and offer no way to sign in with the organization. One possible reason is specific to macOS: the Claude for Government address, set with the `bootstrapUrl` key, is absent from the profile that applies at the computer level. Where the Mac holds a user-level profile as well, gather every key in the computer-level profile by copying them over. The app reads managed configuration at launch, so quit it completely and start it again.